**Q: I picked "Skip all approvals" for a Cowork task on my computer, yet Claude still asks before using one connector tool. Why?**

Most likely your organization set that tool to "Restrict to Ask". Claude Desktop v2.16120.0 (2026-09-29) changed how organization tool policies work in Cowork tasks that run on your computer: a connector tool set to "Restrict to Ask" asks for your approval, including in "Skip all approvals" mode. This applied to newly started tasks only. The release also changed file tools. When an ask policy covers a file tool, Cowork shows an approval prompt instead of refusing the call, so you can approve it and let the task continue.